# How to read the prompt cache clock in the Claude Code VS Code extension

The chat panel of the Claude Code VS Code extension tracks how long the conversation's prompt cache will last. The prompt cache stores already processed context so the next request is faster and cheaper, and it has a lifetime (TTL) of five minutes or one hour.

1. **Know what the clock measures.** The clock icon in the prompt box gives an estimate of the time left before the cache expires. It starts from the cache's lifetime and begins again after every response that uses the cache. Cache-invalidating actions other than compaction leave it running.

2. **Check the New Look setting**, which decides where the minutes appear.
   - Off: the icon displays the remaining minutes during the countdown, for example **12m**.
   - On: the icon is hidden while the countdown runs. Hover over the model name in the prompt box to see the remaining minutes. If you change the model, effort level, thinking, or fast mode, the countdown carries on, but the minutes are unavailable until the next response.

3. **Interpret an icon with no number.** You see the icon without minutes in two situations: the countdown has reached its end, or the conversation was just compacted. It stays that way until the next response.

4. **Expect a rebuild after expiry.** Once the countdown is over, the cache has likely expired, and the answer to your next message can be slower and cost more while the cache is rebuilt.

5. **Lengthen the lifetime if needed.** When five minutes keeps running out between your messages, choose the TTL yourself by setting `promptCacheTtl` to `1h`, which requires Claude Code v2.1.242 or later.